An administrator looking for a way to disable claude.ai sign-in, or for `deploymentLogo`, `deploymentDisplaySubtitle`, `modelCatalogUrl`, or `modelCatalogEnabled`, won't find them when the Claude Desktop 3P configuration is hosted by Anthropic. Disabling claude.ai sign-in is one of the settings that make sense only on the device, and those are excluded along with bootstrap keys. These gaps are limitations of the Enterprise Admin Console.